`BetaManagedAgentsBedrockSessionUpdatedEvent` is the session updated event in the Claude Managed Agents event stream on Amazon Bedrock, a beta API read with `GET /anthropic/v1/sessions/{session_id}/events/stream`. The service emits it when an update to the session changed at least one field. The new configuration applies from the next turn, so the event's arrival does not mean the change is already in effect for a turn in progress.